Two enclosure concepts were sketched on a whiteboard and typed up by a mechanical lead, who never generated them with any modeling tool. He wonders whether that second-class origin weakens the comparison.

In Anthropic's Claude for Manufacturing plugin, the trade-study-report skill can read a variant manifest, the record of design options and scores that the design-space-explore skill produces. When no such manifest exists, the skill takes the matrix and its options from a document or from the conversation instead. The lead can also write a manifest by hand and mark it:

```
cad_backend: none
```

The skill treats a hand-authored manifest with that setting as a valid, complete input, not a fallback. The rule comes from the plugin's shared contract, `shared/contracts/variant-manifest.md`, so his whiteboard options enter the study on equal footing.